**Two ways to create `/deploy` in Claude Code**

Typing `/deploy` in Claude Code behaves identically whether it comes from `.claude/commands/deploy.md` or from `.claude/skills/deploy/SKILL.md`. The first path is a custom command file, and any you already have still function. The second path holds a `SKILL.md` file of instructions, knowledge, or a workflow. Claude Code recommends that form as the successor to custom commands, and it is called a skill.